Before recommending a way for the lab to query unpublished biology manuscripts from Claude, a research software engineer wants to know exactly which operations are available and where the data comes from.

Claude's bioRxiv connector, which covers the bioRxiv and medRxiv preprint servers, provides nine primary tool calls. For finding and reading preprints there are `search_preprints`, `get_preprint` and `get_categories`. Publication outcomes are covered by `search_published_articles`, `search_biorxiv_publications` and `search_publisher_articles`. Funded work is found with `search_by_funder`, and platform-wide metrics come from `get_content_statistics` and `get_usage_statistics`. On the provider side, the connector queries the official bioRxiv/medRxiv RESTful API, which serves metadata stored in their PostgreSQL database. Lab members write ordinary prompts, such as "Find preprints from 2024 that successfully made it into peer-reviewed journals". The engineer should also tell colleagues that preprints are not peer-reviewed.